At two in the morning, an on-call engineer for a travel site sees that the job listing uploaded files on the Claude API has failed with HTTP 400. The log records only the status, and the request looks the same as it did yesterday.

The response body can say more. Besides the general HTTP errors that any method can return, the Claude API's List Files endpoint (`GET /v1/files`) has four specific error codes, all sent with HTTP status 400. The code is the value of `error.details.error_code` in the body, and it is one of these:

- `claude_code_key_creator_not_member`
- `cmek_key_disabled`
- `cmek_key_network_blocked`
- `organization_on_hold`

Because all four share one status, the status alone cannot tell them apart. The engineer changes the job to read and log `error.details.error_code` when it is present, and keeps the existing handling for general HTTP errors.